**I administer our company's Claude Enterprise plan. Claude in Chrome is on by default for our people, and I'd have to go disable it, correct?**

It works the other way around. According to Anthropic, Enterprise plans start with Claude in Chrome turned off, so it stays off until an admin enables it. As an admin you can switch it on, and you can also restrict it to approved domains, which limits Claude in Chrome to the domains on your approved list. Anthropic stated this when announcing that the Claude in Chrome side panel is now a Claude Cowork session, where browser conversations are saved to history and use a person's skills and connectors.